The Compliance API's session delete endpoint, in beta for Enterprise plan organizations with the API enabled, makes the API stop returning a Claude Tag session and its transcript. It doesn't erase everything connected to the session. Some data about the session stays. Memory, meaning the notes Claude saved, stays as well, and so do artifacts, the pages the session published to claude.ai.